**Audit checklist: the trust settings of a Keycloak realm**

Use this list to inspect a Keycloak realm that accepts workload authorization grants signed by a self-hosted Claude Managed Agents deployment. Keycloak can run as the authorization server for these grants, but it checks none of `typ`, `agent_id`, or `resource`. The required settings compensate for that, so an omitted one is a finding, as is a changed default that the setup does not call for.

**Identity provider**
- The deployment is registered as a **JWT Authorization Grant** provider under its issuer URL.
- **Use JWKS URL** is off.
- **Validating public key** contains the deployment's key set.

**Deployment's client**
- The client ID differs from the deployment's issuer URL.
- **Client authentication** is on.
- **JWT Authorization Grant** is the only enabled flow, and the provider is allowed.
- The **Credentials** tab shows **Signed JWT**.
- The **Keys** tab holds the key set, imported as a **JSON Web Key Set**.
- Of the client scopes present at creation, only `basic` remains. The second page of the list must be opened, because `roles` and `web-origins` are there and have to be removed.
- **Full scope allowed** is off in the dedicated scope.

**Replacement for the `typ` check**
- The realm requires the `platform` claim, which only grants carry.
- A client profile has a `jwt-claim-enforcer` executor that limits the claim to `managed_agents`.
- A client policy applies that profile, and its `identity-provider-alias` condition lists the deployment's provider.

The realm also needs its substitutes for the other two checks: a realm dedicated to one deployment and one MCP server in place of `resource`, and a user per agent in place of `agent_id`.